If Claude Code refuses an MCP server because your organization allows only plugin-provided servers, you have a route of your own and a route through your administrator. On your side, install a plugin that supplies the server. Your administrator can package the server in a plugin, or list it in `managedMcpServers` provided it's a remote server using HTTP or SSE. The restriction comes from the managed setting `strictPluginOnlyCustomization` being `true` or a list that includes `mcp`.